**Comparison: Conversational AI Tools and Claude Cowork**

Anthropic's Claude Cowork product guide says most AI tools are conversational and presents Claude Cowork as a different kind of product. The contrast, as the guide draws it, runs as follows.

| | Conversational AI tool | Claude Cowork |
|---|---|---|
| What the user provides | A question typed in a chat window | A described outcome, such as "build me a quarterly planning deck" |
| What comes back | An answer | Something tangible, delivered across the user's files and tools |
| Who does the remaining work | The user turns the answer into a deck, doc, spreadsheet or sent email | Claude plans the steps and executes them |

The guide sums up the difference by calling Claude Cowork "built for the work, not just the answer," and it attaches several practical claims to that phrase.

**Time.** Users get hours back in their week, the guide says, because Claude takes on the context-gathering and tedious work they would usually skip or push off.

**Breadth of evidence.** Decisions rest on everything relevant, "not just the three tabs you happened to have open."

**Traceability.** According to the guide, the output is polished and carries citations back to the real files and messages. The guide sets this against plausible-sounding text assembled from nothing and describes the cited output as something the user can trust.